`--debug-token-dir <path>` and `--api-url <url>` are two Claude Code self-hosted runner flags that ordinary deployments leave alone. The first writes live tokens to disk so they can be inspected; it is unset by default, has the variable `SELF_HOSTED_RUNNER_DEBUG_TOKEN_DIR`, and is for debugging only, not for production. The second sets the API base URL, defaults to `https://api.anthropic.com`, has no environment variable, and should be overridden only for testing. Both belong to the runner used in self-hosted environments, a public beta on Team and Enterprise plans.